To tell how many revisions an agent has made before a given grading pass, a Claude Managed Agents (beta) client reads a 0-indexed counter. A value of `0` means the grader is making its first evaluation against the rubric, `1` means it is re-evaluating after the first revision, and the numbering goes on from there. The counter is the `iteration` field, delivered with `id`, `outcome_id` and `processed_at` when the grader starts on an iteration loop. The event that holds them is `span.outcome_evaluation_start`.